An `InvalidArgument` error in Office JS (used inside Excel add-ins) can come from setting `.values` on a range just after calling `.merge()` on it. The merged range keeps reporting the dimensions it had before the merge. The order that avoids the error puts the value in the top-left cell first, by itself, with merging and formatting after:

```js
ws.getRange("A1").values = [["INCOME STATEMENT"]]; const h = ws.getRange("A1:G1"); h.merge(); h.format.fill.color = "#1F4E79";
```

Both the explanation and the workaround come from the 3-statement-model skill in Anthropic's anthropics/financial-services repository.